A first experiment with Claude Managed Agents needs no files, vaults, spending cap or label. Seven session creation parameters can stay out of the request: `metadata`, `title`, `initial_events`, `resources`, `vault_ids`, `async_tools` and `budget`. Leaving some of them out is permanent, because `async_tools` and `vault_ids` are create-only and a budget can never be added later. What cannot be skipped is the reference to a pre-created agent and the ID of the environment that the session uses, which go in `agent` and `environment_id`.